The environment key in the claude-quickstarts Cloudflare Worker self-hosted sandbox demo stays in the Worker and the Durable Object, both of which are code the developer wrote. The agent running in the session cannot read the key, because its bash tool is only a stub and its filesystem is a `Map`. On the question of where the key lives, the demo's README also states: "No org API key is involved anywhere."